# How to give Claude both a policy note and a retrieved snippet, with citations (C# SDK)

A support bot has two things to ground an answer in: a short note that the team wrote and a snippet returned by its own search index. The Claude API C# SDK accepts both in one user message.

**Step 1. Declare the list explicitly.** The message's `Content` needs `new List<ContentBlockParam> { ... }`. Bare brackets in that position produce compiler error CS9174.

**Step 2. Add the note as a document.** Use a `DocumentBlockParam` with a `PlainTextSource`, a `Title`, and a `CitationsConfigParam` whose `Enabled` is true. The setting belongs to that document, so a second citable document would need its own.

**Step 3. Add the snippet as a search result.** A `SearchResultBlockParam` takes a `Source`, a `Title`, its `Content` and its own `Citations` setting.

**Step 4. Ask the question** in a `TextBlockParam`.

```csharp
new UserMessageParam
{
    Content = new List<ContentBlockParam>
    {
        new DocumentBlockParam
        {
            Source = new PlainTextSource("Support answers tickets on weekdays."),
            Title = "Support Note",
            Citations = new CitationsConfigParam { Enabled = true },
        },
        new SearchResultBlockParam
        {
            Source = "https://docs.example.com/api",
            Title = "API Reference",
            Content = [new() { Text = "Rate limit: 1000 requests per hour." }],
            Citations = new() { Enabled = true },
        },
        new TextBlockParam { Text = "What is the rate limit, and when is support available?" },
    },
}
```

Two properties named `Content` appear above and they follow different rules. The one inside `SearchResultBlockParam` is written with brackets. The one on the message is the one that requires the explicit list.

**Step 5. Read the search citations.** A citation of a `search_result` block comes back as `CitationsSearchResultLocation`, with `Citations` in the plural. Its `CitedText` gives the passage and its `Source` identifies the result.